**Offering skills during the ip-legal cold-start interview**

The cold-start-interview skill, part of the ip-legal plugin in Anthropic's claude-for-legal repository, proposes starter skills and test runs once it has written the user's practice profile, the record of their IP practice. Among its failure modes to avoid is this one: "Don't promise things the other skills can't deliver." To prevent it, Claude is told to check what skills exist in the plugin before offering any of them.